# Code Review: A Request Body for the Claude API's Update User Profile Endpoint

The pull request builds this JSON body for `POST /v1/user_profiles/{user_profile_id}`, which edits a user profile (the record of an entity that the platform serves through the Claude API). The author wants to change the plan tag, delete the trial tag, blank the name and erase the country.

```json
{
  "metadata": { "plan": "team", "trial": null },
  "name": "",
  "external_user_details": { "country": null }
}
```

**`"plan": "team"`.** This line is correct. The endpoint merges `metadata` into what is stored, so a provided key overwrites its old value and keys that aren't mentioned stay put.

**`"trial": null`.** Metadata values are strings, and the way to remove a key is to set it to an empty string. Change this to `"trial": ""`.

**`"name": ""`.** The empty-string removal belongs to metadata. A `name` string has a minimum length of 1 and a maximum of 255 characters. Send a real replacement, or omit `name` to keep the stored one.

**`"country": null`.** `external_user_details` holds details about the entity as the platform states them. A value there can be replaced by sending a new one, but once set it cannot be cleared, and `null` is rejected. Drop this line.

**Validation.** Please add a check on the metadata map: at most 16 keys, keys up to 64 characters, values up to 512 characters.

Revised body:

```json
{
  "metadata": { "plan": "team", "trial": "" }
}
```